**Download Eligibility List (Claude API)**

Download Eligibility List is a beta endpoint of the Claude API, called as `GET /v1/user_profiles/eligibility_lists/{eligibility_list_id}/content`. It returns the file that belongs to a single version of an eligibility list, and the `eligibility_list_id` in the path selects which version. Access is restricted: only platforms that Anthropic has approved for this can call it. Because the endpoint is in beta, each request must carry `platform-efs-attestation-2026-11-05` in the `anthropic-beta` header.